**Q: I heard that once the triage says a PIA is needed, I can go straight into drafting it without starting over. True?**

True. After a PIA REQUIRED or DPIA MANDATORY result, the use-case-triage skill in the privacy-legal plugin of Anthropic's claude-for-legal repository tells Claude to always offer to start the privacy impact assessment (PIA) right away: "Want me to start the PIA now?" If you say yes, Claude is to load the `pia-generation` skill and continue in the same conversation, passing along the activity description and any triggers already identified. If you say no, the triage result stands, and you can run the PIA at any later time with:

```
/privacy-legal:pia-generation [activity]
```